# How to give Claude a data file to analyze

The code execution tool on the Claude API can work on files that you supply. The Files API carries the file to the platform, and a `container_upload` content block points Claude at it by ID.

**Step 1: check the format.** The tool's Python environment processes a range of uploaded types, including CSV, Excel (.xlsx and .xls), JSON, XML, images (JPEG, PNG, GIF, WebP) and text files such as .txt, .md and .py.

**Step 2: upload.** In the Python SDK, `client.files.upload` returns an object whose `id` identifies the file.

**Step 3: reference the file.** Make the user message a list with a text block for the instruction and a `container_upload` block for the file.

**Step 4: include the tool.** The same request must list code execution in `tools`.

```python
from pathlib import Path
import anthropic

client = anthropic.Anthropic()

file_object = client.files.upload(file=Path("data.csv"))

response = client.messages.create(
    model="claude-opus-5-6",
    max_tokens=4096,
    messages=[
        {
            "role": "user",
            "content": [
                {"type": "text", "text": "Analyze this CSV data"},
                {"type": "container_upload", "file_id": file_object.id},
            ],
        }
    ],
    tools=[{"type": "code_execution_20250825", "name": "code_execution"}],
)

print(response.to_json())
```

Data analysis, file parsing and visualization are among the tasks for which supported models like `claude-opus-5-6` choose to run code. The same goes for non-trivial math, algorithms, simulations and prompts that explicitly ask to "run," "compute" or "execute."

All of the work takes place in a secure, sandboxed container that has no internet access. Plan the analysis around the pre-installed libraries, because downloading packages at runtime is not possible.